Edge cases and ambiguous tickets are an area where Claude can route more effectively than traditional machine learning (ML) systems. Traditional ML often struggles with outliers and unclear inputs, and it frequently either assigns the wrong class or defaults to a catch-all category. Claude is better able to read the context and nuance of a support ticket. The potential result, not a guaranteed one, is fewer misrouted or unclassified tickets requiring manual intervention.